At a furniture retailer, the cloud team hasn't yet created the Amazon S3 bucket meant for Claude's safety data. The developer of the store's shopping assistant already knows the AWS account, region and name they agreed on, and thinks she has to wait.

She can go ahead. For customer-owned storage in Enterprise Frontier Safeguards (beta), which keeps a workspace's Sealed Safety Data in a bucket in your own cloud account, the Admin API accepts a registration before the bucket exists. Registering creates an External Storage, which is Anthropic's record of the bucket and not the bucket itself.

The details she registers are what the Claude Console uses to fill in the setup file. That file still has to come from the Console, where an Organization Admin gets it; most other steps can run through the API.